`interest_rate_curve` is the tool that the LSEG Financial Analytics Plugin's `/macro-rates` command uses for the chosen country's government curve. Claude is told to call it in two stages, list and then calculate, and to extract yields at standard tenors (maturities). From those yields it computes three slopes, 2s10s (2-year to 10-year), 3M-10Y (3-month to 10-year) and 5s30s (5-year to 30-year), and then classifies the shape of the curve.